# Questions about missing tools in Claude Code subagents

**I listed `AskUserQuestion` in my subagent's `tools` field. Why can't it use the tool?**

Claude Code strips a fixed group of tools from each subagent that isn't a fork, and naming them in `tools` doesn't bring them back. The group is `AskUserQuestion`, `Workflow`, `WaitForMcpServers`, `ScheduleWakeup`, `propose_skills`, `EnterPlanMode`, `CodeHost` and `EndConversation`, the last of which is able to end the main conversation only.

**A built-in tool vanished and I saw no error. Is that expected?**

Yes, if the subagent runs in the background, which is the default. Background subagents keep a defined set of built-in tools, such as `Read`, `Bash` and `Edit`. Claude Code removes most built-ins outside that set, whether the subagent inherited them or listed them in `tools`. An error appears only when the removal leaves the `tools` list resolving to nothing. Don't depend on those other built-in tools in a background subagent.

**Can a subagent call `ListAgents`?**

A foreground subagent inherits `ListAgents` when cross-session messaging is enabled for the session. A background subagent doesn't keep it.

**My main conversation has no `WebFetch`. Do subagents lack it too?**

Only some do. In a session where Claude reads web pages through the built-in `web-fetch` subagent, the main conversation has no `WebFetch` tool of its own, and the same is true of forks and of teammates in agent teams. Any other subagent that Claude starts with the Agent tool can still call `WebFetch` itself.